Most mornings after an outage, a customer success manager messages Ibrahim asking for the customer write-up, and he hasn't started it. He has a phone reminder for this and keeps dismissing it.

A scheduled task in Claude Cowork replaces the reminder. Ibrahim already saved his review process as a skill named `/incident-review`. He can open **Scheduled** in the sidebar, or ask Claude:

```
Set up a scheduled task for every weekday at 9am: check for any #inc- channel marked resolved in the last 24 hours, run /incident-review on it, and write the draft to Support/Incidents/<incident-id>/customer-review.md.
```

Each weekday at 9am the task finds newly resolved incident channels, runs the skill on each and writes a first cut to the incident folder. If that folder is on his computer, the computer must stay on and awake with the Claude desktop app open.